The Zoom Video SDK for Linux handles raw media in both directions. Raw data access captures raw audio and video frames from a session, with video as YUV420 and audio as PCM. Raw data injection goes the other way and sends custom audio or video into a session. For screen sharing, the SDK can share screens or inject custom share sources. These capabilities are listed in the `video-sdk/linux` skill of the Zoom plugin in Anthropic's knowledge-work-plugins repository.